**Q: Can Claude tell me why one of my Sisense Pulses went off? And is there anything to watch out for?**

Yes. The Sisense MCP connector lets you check your Pulses from a Claude conversation and see what fired, why it fired, and the data behind it. One side effect deserves attention: if you run a Pulse on demand and it fires, it sends its notifications. The connector never creates, edits or deletes dashboards, widgets, models or data in Sisense, but an on-demand Pulse run can still result in notifications going out.